**Which Java SDK version covers sign-out, managed settings or External Storage**

An administrator who works with Claude Code managed settings through the Admin API needs at least the Anthropic Java SDK release of 2026-11-19, version 3.11.0. Signing organization members out everywhere was supported sooner, from version 3.6.0 on 2026-11-05. External Storage came later and as part of the Admin API beta, on 2026-11-23, in version 3.13.0.